**Pinned to Go SDK 1.60: why is the Files beta header in my logs?**

*I never set `anthropic-beta`, yet `files-api-2025-04-14` goes out on each `client.Beta.Files` call. Our C# service uses the same namespace, so is it affected?*

Your Go release adds the header itself. In Anthropic's Go SDK, `client.Beta.Files` stopped sending `files-api-2025-04-14` in 1.68.0, and in the C# SDK the same change came in 12.44.0. Below those versions, the beta namespace sends it even when you pass no beta names.

Both SDKs use the same names: `client.Files` for the stable Files API, `client.Beta.Files` for Files features in beta, and `Betas` for the beta names. Switch ordinary calls to `client.Files`, or upgrade. Requests that still send the header keep working and keep returning the beta response shapes.